A finance lead at a software company keeps being asked which customers are behind on billing and what their contracts say, and she would like to put those questions to an AI assistant instead of searching records herself. Her company keeps this data in Tabs, whose tagline is "Make complex revenue simple at scale."

The Tabs MCP connector, listed in the Claude marketplace on claude.com, is meant for this. It lets AI assistants like Claude query billing, revenue and contract data held in Tabs. MCP stands for Model Context Protocol, the protocol through which the connector passes those queries. The listing carries an "Add to Claude" button, and the connector offers tools such as `invoices_list`, `payments_list` and `contracts_get` for reaching the data.